An equity research associate has been asked to estimate what a listed manufacturer is worth based on the cash it will generate, and her manager wants a spreadsheet with a short summary he can read first.

The dcf-model skill, titled "DCF Model Builder", covers this job. It sits in the model-builder agent plugin of Anthropic's anthropics/financial-services GitHub repository and builds Discounted Cash Flow (DCF) models for equity valuation following investment banking standards. The skill retrieves financial data from SEC filings and analyst reports, projects cash flows, calculates WACC (weighted average cost of capital, the discount rate) and runs sensitivity analysis. Its output is an Excel model with an executive summary, and the sensitivity analysis appears at the bottom of the DCF sheet. The repository describes such models as drafts for review by a qualified professional, not as investment advice.